Someone says they want "a contractor", work gets under way, and two years on the facts resemble employment. This scenario explains why one skill in Anthropic's claude-for-legal repository applies classification tests ahead of the start date rather than afterward. The skill, worker-classification in the employment-legal plugin, argues that the costliest classification decision is "the one nobody made consciously", so it examines an arrangement while it is still a proposal.